**Slightly nervous here: when Claude finishes a Claude Code cloud session task, does it push straight onto my existing branch? And how do I find out it's done?**

The changes go to a new branch. On completing a task in a cloud session, which runs on cloud infrastructure and not on your machine, Claude pushes its changes to a new branch in your GitHub repository, and you receive a notification. From there you can review what changed and create a pull request directly from the interface. That pull request holds all of Claude's work, ready for your review and for any further changes you decide to make.